A junior operations engineer is reviewing a container build and wonders how the gateway's settings reach the running container, since he sees no step that supplies them later. In the Claude apps gateway on AWS example, stored at `examples/gateway/aws` in the anthropics/claude-code repository, the `Dockerfile` answers this. It defines the runtime image for the `claude gateway` binary, and it bakes `gateway.yaml`, the gateway's config file, into that image. The configuration therefore travels inside the image itself. The same directory offers `gateway.yaml.example` as a template for that file. Like the rest of the example, the `Dockerfile` is meant as a working reference to adapt to one's own environment, not as a supported production deployment.